**`modelOverrides` for gateway aliases**

`modelOverrides` is a Claude Code setting that can give an LLM gateway alias the capabilities of the model behind it. A gateway alias is a model ID that the gateway defines and Claude Code doesn't recognize. An entry maps the underlying model's Anthropic ID, such as `claude-opus-4-8`, to the alias, and it belongs in the settings you distribute to developers. Being client-side, it applies regardless of whether developers use the Amazon Bedrock or Agent Platform format, the Anthropic Messages format, or Claude apps gateway sign-in.